A developer at a hiking-gear shop has started writing three separate setup tickets so that a trail-conditions summarizer on Azure Kubernetes Service (AKS) can call the Claude API with its Microsoft Entra identity. One guided flow in the Claude Console covers all three.

On the Workload identity page (`platform.claude.com/keys/workload-identity`), she clicks **Connect workload** and picks the **Microsoft Entra** tile. The wizard walks through the Workload Identity Federation resources and creates them:

1. A federation issuer for the Entra tenant.
2. A service account for the workload.
3. A federation rule that matches the Entra token's claims.

One control needs attention. The **Token issuer** selector defaults to v1, which serves tenants whose existing app registrations emit v1.0 tokens. Her decoded token shows `"ver": "2.0"`, so she changes the selector to **v2.0 (login.microsoftonline.com)** before continuing.